Fatima manages software for a chain of garden centers. Staff want Claude to help with the stock system and the scheduling site, and she would like to decide for the company which websites Claude can go to before she switches anything on.

That control is part of the built-in browser in Claude Desktop on third-party (3P), the version of Claude Desktop that sends model inference through a provider the organization configures. Anthropic's Claude changelog entry of Sep 17, 2026 states: "Admins can choose which sites Claude may open." Fatima, as admin, can therefore choose the stock system and the scheduling site.

Two other points affect her rollout. The browser is off by default until an admin turns it on for Cowork and Code sessions. Also, a person can work with Claude on a site's pages after that person approves the site.